A backend developer at a logistics firm has called Claude for single answers before, but now she wants a program that carries out a longer task on its own, and she would rather adapt working examples than start from a blank file. She also wonders whether the same examples will still help once she has several cooperating agents and needs to ship them.

Anthropic's claude-cookbooks repository on GitHub has a directory for this, `claude_agent_sdk`, titled "Building Powerful Agents with the Claude Agent SDK". It collects recipes for building agents with the Claude Agent SDK. The recipes start at core SDK fundamentals and go on to multi-agent orchestration, where several agents are coordinated, and to production deployment. She can therefore begin with the basics in that directory and keep using it as her project grows toward a deployed system.